**`ActionButton` props**

`ActionButton` is the TypeScript frontend component, located at `client/components/ActionButton.tsx`, that renders a single action in the Actions Specification (v2) of the Claude Agent SDK email-agent demo. It accepts three props. `action` is the `ActionInstance` to show, meaning a template that the agent filled in with parameters. `onExecute` is a callback that receives an instance ID. `loading` is an optional boolean. A click calls `onExecute(action.instanceId)`.

```typescript
interface ActionButtonProps {
  action: ActionInstance;
  onExecute: (instanceId: string) => void;
  loading?: boolean;
}
```